A systems engineer at a university, Hana, is drafting the configuration for departmental computers. Claude should search Microsoft 365 for staff, without sending mail, creating calendar events or uploading files to SharePoint.

This `managedMcpServers` entry for the remote Microsoft 365 connector in Claude Desktop on 3P blocks those three write tools through `toolPolicy`:

```json
{
  "name": "m365",
  "url": "https://microsoft365.mcp.claude.com/mcp",
  "transport": "http",
  "oauth": {
    "clientId": "APPLICATION_CLIENT_ID_FROM_STEP_2",
    "tenantId": "DIRECTORY_TENANT_ID",
    "scope": "api://07c030f6-5743-41b7-ba00-0a6e85f37c17/access_as_user offline_access"
  },
  "toolPolicy": {
    "outlook_send_mail": "blocked",
    "outlook_create_event": "blocked",
    "sharepoint_upload_file": "blocked"
  }
}
```

Hana replaces the `clientId` placeholder with the client ID of the app registration created in the university's own Microsoft Entra tenant, and `tenantId` with the Directory (tenant) ID.

The entry covers only three of the write tools; Anthropic's Microsoft 365 connector security guide names the rest. The blocks don't change the scopes approved in Entra, so limiting a user's account on other devices takes an Entra control as well.